**Our nonprofit has spreadsheets full of program numbers but no writer on staff. Can Claude turn them into an annual report that donors will actually read?**

Yes. Writing a nonprofit impact report, a document that shows supporters what a program achieved, is a use case Claude Academy lists under the title "Write an impact report," with an estimated time of about 15 minutes in Claude. You supply raw program data and participant outcomes, and Claude builds narratives around them, adds data visualizations, draws out insights for specific stakeholders such as boards, donors and funders, and includes success stories. Because it pairs data analysis with storytelling, the report can both prove impact and encourage continued support. Cross-check the critical metrics against your own records before distributing it.